A warehouse supervisor has a stock list with many columns and worries that it will spill past the edge of his dashboard. The data table CSS in the build-dashboard skill (`/build-dashboard`), part of Anthropic's Data Analyst plugin in anthropics/knowledge-work-plugins, wraps the table in a `.table-section` with `overflow-x: auto`, so a wide table scrolls sideways inside its card.

```css
.table-section { overflow-x: auto; }

.data-table {
    width: 100%;
    border-collapse: collapse;
}

.data-table thead th {
    text-transform: uppercase;
    white-space: nowrap;
    user-select: none;
}

.data-table tbody tr:hover { background: #f8f9fa; }
```

The table fills the width and collapses its borders. Header cells are uppercase, stay on one line and cannot be selected as text. Hovering over a header cell or a body row highlights it with #f8f9fa.